Zyte Web Data, the Claude Code plugin that builds Scrapy spiders from plain-English prompts, analyzes target pages as part of its scraping lifecycle. Target pages are the pages of the website from which data is to be extracted. Its marketplace listing states that this analysis supports both static HTML and JavaScript-rendered content via the Zyte API, so the plugin is not limited to static pages.